A setup script for Claude Managed Agents (beta) might look for existing environments, make a new one, then read or adjust it later. Looking is `GET /v1/environments` (ListEnvironments), and making one is `POST /v1/environments` (CreateEnvironment). Reading and adjusting share the path `/v1/environments/{environment_id}`, with `GET` for GetEnvironment and `POST` for UpdateEnvironment. Python and TypeScript expose these as `list`, `create`, `retrieve` and `update` on `client.beta.environments`; Go uses `List`, `New`, `Get` and `Update` on `client.Beta.Environments`.